**Why an unverified email can't sign a user in**

Someone who controls a workspace (a customer tenant) in a connector's product can register another customer's issuer URL there, because that URL is no secret, or register their own identity provider, which can assert any address. An authorization server should therefore accept an email match only for an address it has verified or one on a workspace-verified domain. The match uses the full address, case-insensitively, with dots and plus tags retained. The opaque `sub` isn't the key and needn't be stored. This `email` lookup applies to Claude-issued assertions in Enterprise Managed Auth, offered on Claude Team and Enterprise plans.